**Q: What limits do the commerce-agents reference agents put on a fact they remember?**

Both memory write paths in anthropics/commerce-agents, `save_memory` and post-turn extraction, send every fact through `validate_fact` in `commerce_common/memory.py`. A fact needs:

- a key of at most 64 characters
- a value of at most 200 characters
- one of the three `MemoryCategory` values
- to pass the `MemoryWriteFilter`, which refuses identifier-shaped values by default

The filter can be changed in two ways, handled in `MemoryRuntime.build`. Setting `memory_blocked_patterns` adds patterns to it, while supplying a filter with `checks` replaces it.